`skill-creator`, a skill in the anthropics/claude-plugins-official repository, ties the need for test cases to the kind of output a skill produces. In its view, skills with objectively verifiable outputs benefit from test cases; it lists file transforms, data extraction, code generation and fixed workflow steps. Skills with subjective outputs, such as writing style or art, often don't need them. Claude is to suggest the appropriate default for the skill type but let the user decide.